**`CLAUDE_CODE_PROPAGATE_TRACEPARENT` with a proxy**

`CLAUDE_CODE_PROPAGATE_TRACEPARENT=1` tells Claude Code to pass W3C trace context when `ANTHROPIC_BASE_URL` points at a proxy. With it set and beta tracing active, the context reaches model requests, MCP (Model Context Protocol) requests over `http` and `sse`, and local commands. The setting is meant for a proxy that accepts unrecognized headers, because on requests the context travels in the `traceparent` header.

```bash
export CLAUDE_CODE_PROPAGATE_TRACEPARENT=1
```